**Growing MCP without destabilizing the core**

The Model Context Protocol (MCP) community wanted room to experiment with new capabilities without changing the stable core protocol and without forcing every client and server to take each addition on. The approach chosen was optional, composable extensions, with clear points at which the community can propose, review and adopt enhanced functionality. The lightweight framework behind this, including how extensions are governed and presented, came from SEP-2133 ("Extensions", created 2025-01-21), a Final proposal that does not reflect later protocol changes.